**A reviewer objects to a wildcard grant**

In code review for a concert ticketing assistant, a teammate flags a custom IAM policy that allows `sts:GetWebIdentityToken` on `"Resource": "*"` with no restriction. Claude Platform on AWS needs the action: its gateway calls AWS STS as the caller to get a JWT that it forwards to Anthropic.

A condition answers the objection. This statement allows the action only when the gateway makes the call and names one of Anthropic's two audiences:

```json
{
  "Effect": "Allow",
  "Action": "sts:GetWebIdentityToken",
  "Resource": "*",
  "Condition": {
    "ForAnyValue:StringEquals": {
      "sts:IdentityTokenAudience": [
        "https://api.anthropic.com",
        "https://platform.claude.com"
      ]
    },
    "StringEquals": {
      "aws:CalledViaLast": "aws-external-anthropic.amazonaws.com"
    }
  }
}
```

The `AnthropicFullAccess`, `AnthropicLimitedAccess` and `AnthropicReadOnlyAccess` managed policies restrict the action the same way. The custom policy must also allow `sts:TagGetWebIdentityToken`, which every caller needs too.